The `value(...)` method of the `MultipartField` builder sets the content of a file upload in the Anthropic Java SDK. On `MultipartField.<InputStream>builder()` it takes an `InputStream`, which can be opened from a local path, from a URL or from bytes in memory.

```java
// Local path
InputStream fromDisk = Files.newInputStream(Paths.get("/path/to/file.pdf"));

// URL
InputStream fromUrl = URI.create("https://example.com/path/to/file").toURL().openStream();

// Bytes in memory
InputStream fromMemory = new ByteArrayInputStream("content".getBytes());
```

Any one of the three can be the argument to `.value(...)`.